`user.define_outcome`, sent together with a drafted starter rubric, is how a scheduled run in Claude Managed Agents (beta) should begin when its job is one deliverable. Examples are the weekly report, the findings file from a compliance scan and a dataset. Sessions follow the same default. The alternative starting event in a deployment's `initial_events`, `user.message`, is for runs that are conversational or that leave no checkable output.